`schedule` and `initial_events` are what turn ordinary session configuration into a scheduled deployment in Claude Managed Agents (beta), meaning an agent that runs on a recurring cron schedule. The first says when the deployment fires, and the second lists the events that kick off each run. Everything else in the deployment is what a session needs anyway: an agent and an environment, plus optional files, GitHub repositories, memory stores and vaults. Files and GitHub repositories require a cloud environment.